Three services written in three programming languages power a ferry operator's passenger assistant, and all of them call Claude. The lead developer uses Claude Code for each one and has started writing her own cheat sheet so that it has current details on the Messages API and Claude Managed Agents.

Anthropic already maintains that material. The Claude API skill, released on April 29, 2026, is an open-source Agent Skill that gave Claude up-to-date reference material for building on the Messages API and Claude Managed Agents across eight languages.

It was distributed in two ways. The skill was bundled with Claude Code, so she has it in the tool she already uses. It was also published in the Anthropic skills repository at https://github.com/anthropics/skills/tree/main/skills/claude-api, where she can read its contents and check whether her three languages are among the eight.